**Release checklist for a per-session sandbox image in Claude Managed Agents**

Run through these checks before shipping an image for self-hosted, one-sandbox-per-session deployments of Claude Managed Agents (beta, header `managed-agents-2026-04-01`). Two credentials matter. The work item's secret is issued by Anthropic for a single session, and the environment key (`ANTHROPIC_ENVIRONMENT_KEY`) reaches all sessions in the environment. The worker, which is the process in the sandbox that runs the session, should operate on the secret alone.

1. **Confirm the worker's version.** Secret-only operation requires one of these releases or a later one:
   - `ant` CLI 1.32.0, or 1.33.0 if the sessions use memory stores
   - Python SDK 1.5.0
   - TypeScript SDK 0.125.0
   - Go SDK 1.72.0
2. **List the variables the launcher passes in.** Whatever sits in the worker's environment is readable by the commands the agent runs, so keep the list short.
3. **Check the secret's scope.** Each secret must enter only the sandbox that serves its session. A launcher that shares one session's `ANTHROPIC_WORK_SECRET` with other sandboxes fails this check.
4. **Search the logging code.** No log line may contain the secret, whether it is printed alone or as part of a dump of the work item or the environment.
5. **Know what failure looks like.** Without a usable secret and without an environment key, the worker quits with an error before it runs any tool call. A worker older than the versions in step 1 quits in the same manner.
6. **Agree on the response to that failure.** The message mentions the environment key, which makes adding the key look like the remedy. Don't add it. Verify the version in the image, and verify that the secret actually arrives in the sandbox.